**How do I get Claude to give me an overview of a table before I start analyzing it?**

Use the explore-data skill in the data plugin of Anthropic's knowledge-work-plugins GitHub repository (anthropics/knowledge-work-plugins). You invoke it as a slash command and pass either a table name or a file:

```
/explore-data <table_name or file>
```

The command generates a comprehensive data profile of that table or uploaded file. Its purpose is to let you understand the dataset's shape, its quality and the patterns in it before you dive into analysis. The data plugin is designed primarily for Cowork, Anthropic's agentic desktop application, and it also works in Claude Code.